**An error from a client that has a project but no workspace**

A TypeScript app calls `new AnthropicGoogleCloud()` with only its Google Cloud project configured, and the client raises an error. Claude Models on Google Cloud (Anthropic managed), whose SDK clients are in beta, expects an Anthropic workspace ID as well, unless a base URL has been given through `ANTHROPIC_GOOGLE_CLOUD_BASE_URL`. User profile routes (`/v1/user_profiles`) and organization-level paths beginning `/v1/organizations/` can do without one. For everything else, the missing piece is `ANTHROPIC_GOOGLE_CLOUD_WORKSPACE_ID`.

```bash
export ANTHROPIC_GOOGLE_CLOUD_WORKSPACE_ID=wrkspc_...
```